**Q: Project ID or project number? I keep mixing up which one EFS on Google Cloud wants.**

Both, at different moments. With Enterprise Frontier Safeguards (EFS, beta) on Claude models on Google Cloud (Google managed), the project **ID** is what you enter when linking a project in Anthropic's Verification Portal. The project **number** goes in your approval request to the Anthropic account team, one for each project that will call Claude with EFS. This command turns an ID into a number:

```bash
gcloud projects describe PROJECT_ID --format='value(projectNumber)'
```

Two more details belong in that request: your organization's name, and whether you'll use your own encryption key.